A row with no name and no email in a Claude apps gateway spend summary usually has a simple cause: that developer has not yet made an inference request through the gateway. Lacking a user directory to look people up in, the gateway records last-seen identity values from the session JWT of each user. Until the first request arrives there is nothing to record, which is why the `/v1/organizations/spend_limits/effective` response shows `null` for `actor.name` and `actor.email_address`.